**Fewer approvers for low-risk changes**

Suppose most pull requests should get two approvals, while a low-risk one needs just a single approval. That policy requires something to answer the question "how risky is this change?" and a rule that acts on the result. In Claude Approvals, the part that answers is called a classifier. It carries a name, asks one question about the change, and replies from a defined list of answers. Whether Code Review passed is another question a classifier answers. Organizations on Team and Enterprise plans can use Claude Approvals as a public beta.